**Members missing a plugin just after an upload**

Members of a Claude Enterprise organization can lose access to a plugin while a newly served version is being scanned, and also after that scan fails. This can follow an upload through the Plugins API, because an organization-owned plugin that is not pinned to a version normally serves such uploads immediately. Publishing by a member or administrator works differently: once the publish goes through, that version is served and the plugin is pinned to it. These rules describe behavior with content scanning turned on.